**How to save research findings with the `/customer-research` skill**

Knowledge Capture is the last workflow step of `/customer-research`, a skill in the customer-support plugin from Anthropic's knowledge-work-plugins repository. Its stated purpose is to build institutional knowledge and reduce duplicate research effort across the team.

**1. Check whether the research deserves an entry.** The skill names five reasons to document it. The question has come up before or likely will again. The research took significant effort to compile. The answer required synthesizing multiple sources. It corrects a common misunderstanding. It involves nuance that is easy to get wrong.

**2. Choose among Claude's offers.** Once research is complete, the skill has Claude suggest capturing the result with questions such as these:
- "Should I save these findings to your knowledge base for future reference?"
- "Want me to create a FAQ entry based on this research?"
- "This might be worth documenting — should I draft a runbook entry?"

**3. Fill in the documentation format.** The question or topic serves as the heading, two fields record the verification date and confidence level, and five sections follow:

```
## [Question/Topic]

**Last Verified:** [date]
**Confidence:** [level]

### Answer
[Clear, direct answer]

### Details
[Supporting detail, context, and nuance]

### Sources
[Where this information came from]

### Related Questions
[Other questions this might help answer]

### Review Notes
[When to re-verify, what might change this answer]
```

Review Notes is the forward-looking part of the entry, because it tells a later reader when the answer needs checking again and what could alter it.